Some households keep alternative-investment funds on more than one platform, so querying a single system could miss part of the book. For that reason, when Claude assembles a client's alternatives positions before an advisor's review, it dispatches reads to iCapital, to Addepar and to CAIS alike, and the brief draws on whichever of them come back with data. This procedure is Step 1 of alts-brief, a skill in the Claude for Financial Advisors plugin that Anthropic publishes in the GitHub repository anthropics/claude-for-financial-advisors.